A mobile developer spends most of her day chatting with Claude about app code, and she is tired of switching to a terminal every time a build goes red or a test suite slows down. She wants to handle that work in the same place.

The CircleCI listing on the Claude marketplace, at claude.com/marketplace/plugins/circleci, addresses this. It is a connector for CI/CD pipelines, the automated sequences that build, test and deploy code. According to the listing, it lets a user manage those pipelines, debug failed builds and optimize test suites directly from Claude, with "no terminal required." To set it up, she opens the listing and selects "Add to Claude." From then on she can raise pipeline questions in ordinary conversation.